Which desk a person usually sits at, and on which days that person is normally in the office, are patterns that Claude can show to someone who books desks in the Robin workplace platform. The same user can ask Claude for the bookings they have coming up. Both views belong to the desk booking features of the Robin (Workplace) integration in the Claude marketplace.